**An export that always stops at 100 rows**

The platform team at a large manufacturer knows it has far more than a hundred Claude chat projects, yet a junior engineer's nightly export contains exactly 100 rows. The script reads only the first page.

The Claude API's Get Chat Project Usage endpoint (Claude Enterprise plan, API key with the `read:analytics` scope) paginates with two parameters. `limit` sets the results per page, from 1 to 1000, and defaults to 100. `page` takes the opaque cursor, a token passed back unchanged, from the previous response's `next_page` field. When `next_page` is null, there are no more results. The fix is to repeat the request with each new cursor until null appears.

```bash
curl -G https://api.anthropic.com/v1/organizations/analytics/apps/chat/projects \
    -H "Authorization: Bearer $ANTHROPIC_API_KEY" \
    -d 'date=2026-06-02' \
    -d 'limit=1000' \
    --data-urlencode "page=$NEXT_PAGE"
```

The first request omits `page`, and `$NEXT_PAGE` holds the previous `next_page` value.